**Cases with no Claude Code version tolerance**

In four situations, a corporate launcher that starts any Claude Code version other than the one Claude Desktop on 3P passed is not accepted for a Code session. The first is a launcher that runs on the device itself instead of on an SSH host. The second is a Claude Desktop version older than 18.35363.0. The third is a device configured through the Enterprise Admin Console. The fourth depends on a key being `true` on the device, and that key is `sshHostProgramsPreinstalled`.